The **Seats** page in the organization admin area of Claude for Government is meant for organization owners. It breaks the organization's seats down by seat tier and gives two figures for every tier: how many seats the organization holds and how many of those are currently assigned to users. An owner opens it to see how many seats of each tier are available and how many are in use. The page only displays these numbers. It is read-only, so changes to seats and tiers are made elsewhere.